Automatic prompt caching on the Claude API, set by a top-level `cache_control` field, runs on the same caching infrastructure as explicit breakpoints placed on content blocks. Four things carry over unchanged: pricing, minimum token thresholds, context ordering requirements (`tools`, then `system`, then `messages`) and the 20-block lookback window, which caps how many positions are checked per breakpoint for a matching cache entry.